BigFinance Bench is a benchmark built by Rogo, which operates an AI platform for investment banks, private equity firms, and other financial firms. It contains 928 open-ended research tasks written by finance professionals. The tasks cover valuation, comparables, M&A, earnings quality, and screening. In Rogo's evals, models work open-book with tools, just as someone in finance would.